**Terminal works, Claude Desktop is blocked**

On Monday the help desk at an architecture firm gets a cluster of tickets. Developers using Claude Code in the terminal are fine, but designers on Claude Desktop can't get a response. Over the weekend, the proxy in front of the firm's Claude apps gateway, the self-hosted service that relays requests to the model provider, started demanding a short-lived token in an extra header.

The terminal clients pass because of `customHeadersHelper`, the Claude Code settings key (v2.1.341 or later) that names a script printing that header. Claude Desktop sessions connected to the gateway through `bootstrapUrl` don't send the header. Any proxy that insists on it blocks those sessions.

The administrator, Hana, stops debugging the script, since it isn't the cause. An organization that has Claude Desktop users connected through `bootstrapUrl` has to account for them before making the header mandatory at the proxy.